**Design note: how moving Claude Code to the Enterprise Admin Console touches Claude Desktop**

An organization that manages Claude Code in the terminal and in VS Code from the Enterprise Admin Console may run Claude Desktop on the same computers. Some migration steps leave Claude Desktop alone, and others change it.

*The sign-in switch is independent.* Turning **Allow sign-in from Claude Code in terminals and IDEs** on or off doesn't affect Claude Desktop.

*The Desktop profile stays.* The cleanup removes Claude Code's policy only: `managed-settings.json` with any drop-in files, the MDM profile, or the registry policy, on pilot computers first. The Claude Desktop configuration profile must remain in place. Developers should get their sign-in instructions immediately, because the computer has neither the old file's rules nor the console's settings until they sign in.

*Code sessions lose the removed rules.* The rules in Claude Code's managed settings also apply to Code sessions in Claude Desktop, so removing them ends their effect there too. A rule survives if a field on the console's **Desktop 3P** pages sets it. On Claude Desktop 19.56994.0 or later, the restrictions in the console's JSON also keep applying in Code sessions.

*One field is Desktop-only.* **Auto mode rules**, on the **Capabilities** page, applies to tasks and Code sessions in Claude Desktop. It doesn't apply to the terminal or VS Code. For those, Auto mode's deny rules (`autoMode`) need managed settings on the computer, as do `allowManagedPermissionRulesOnly` and `sandbox.filesystem.allowManagedReadPathsOnly`, because Claude Code ignores all three in the console's JSON.

*Requiring the sign-in conflicts with Desktop.* Only a managed settings file can force developers to sign in from Claude Code, and that file stops Claude Desktop from working on the computer.